# Two questions behind every request: who sent it, and with which key

The Usage and Cost Analytics API (beta, header `anthropic-beta: analytics-usage-cost-2026-08-24`) records two separate things about a request. The `actor` dimension names the identity that the request is attributed to. The `api_key_id` dimension, which applies only to Claude Console organizations, names the key involved.

An actor can be a user, a service account, or a federated cloud identity, meaning an AWS or Google Cloud principal in an organization that reaches Claude through its cloud platform. The API key fills the role only as a fallback, when none of those three stands behind the request.

The two dimensions therefore often disagree. A personal key acts as its user and a service account key acts as its service account, so the identity appears in `actor` and the key's ID in `api_key_id`. A legacy workspace key has no linked identity, which makes it its own actor.

Service accounts reach the `actor` field by two further routes. A Workload Identity Federation token is attributed to the service account it acts as. Token usage from some Claude Managed Agents sessions is attributed to an Anthropic-managed account (`svac_...`), which is missing from the list of service accounts you created.

Claude Code shows the separation well. A member who signs in with a Claude Console account is the actor under any sign-in method. If sign-in created a key, which lives in the Claude Code workspace, `api_key_id` carries its ID. After a sign-in without an API key, the field is `null`.

The filters follow the same split. `api_key_ids[]=apikey_...` selects everything the key authenticated, regardless of attribution. `actor_ids[]=apikey_...` selects only requests attributed to the key itself, so it leaves out a personal key's traffic.